Users of a sewing-pattern assistant often fire off two messages in a row. When the app summarizes older history on `claude-opus-5-5`, the dividing line sometimes lands between such a pair, and the reasoning in the retained turns stops being valid.

With compaction on the Claude API (beta, `compact-2026-09-04`), the first kept message needs a different role from the last summarized one, and it can't be a mid-conversation `role: "system"` message. In either case the API merges it into the last summarized message. That breaks a condition for preserved thinking, under which `claude-opus-5-5` checks earlier thinking blocks against their conversation.

A dependable boundary already exists in the app's logs. Pick a request that was sent earlier and compact exactly its `messages`. The kept turns, which follow the compaction block, then start with Claude's reply to that request.